A developer at a public library is building a kiosk that suggests books to visitors. She learned to write Claude requests on a hobby project. The library's sign-in and invoices all run through AWS, so she assumes that a second request format is waiting for her.

Claude in Amazon Bedrock spares her that work. It is the offering that serves Claude through the Messages API on Amazon Bedrock's `bedrock-mantle` endpoint, at this path:

```
/anthropic/v1/messages
```

The Messages API shape there is the same one used with the Claude API, so what she knows about composing requests carries over. The surrounding pieces are what differ: authentication, billing and security boundaries are AWS-native. She needs an AWS account with Amazon Bedrock model access enabled for her chosen Claude model, and one of three ways to authenticate: a Bedrock service role (recommended), an IAM assumed role, or a bearer token.